A skincare brand's creative lead hesitates to attach plain studio photos of a bottle to a video job. She fears they will take over and turn a casual selfie clip into a product turntable.

According to the QuickDesign skill in the anthropics/claude-plugins-community repository, that doesn't happen with Seedance 2.0 R2V (reference-to-video). Product anchors, meaning raw product photos passed with `--reference-image` as `@Image2` and `@Image3`, don't dominate the action. Seedance treats them as identity locks for the prop, while `@Image1`, the nano-banana-2 edit showing subject and product together, remains the anchor for action, pose and setting.

The skill compares this to `audio_urls`, which serves voice continuity: it is the same pattern, applied to visual identity. She can therefore pass the bottle photos to `quickdesign video generate --provider seedance` and state in the prompt that the held bottle matches `@Image2 / @Image3` exactly.